The iManage Work Connector for MCP connects governed iManage content to Claude, and several of its 14 tools relate to documents. These include `download_document`, `get_document_profile`, `get_document_versions`, `get_recent_documents` and `get_rows_from_csv_document`. Each of the five is named in the tool list of the iManage Work entry in the Claude marketplace.